"Claude Code for State and Local Governments," an on-demand Anthropic webinar, has three parts. It begins with a brief overview of Claude Code, Anthropic's agentic coding tool, and of how state and local governments are deploying it against real use cases. A two-part demo follows, showing a policy change and a modernization assessment on a real benefits app. The session ends by opening the floor to audience questions.